A QA engineer keeps a text file of instructions that he pastes into Claude Code for routine GitHub work. A teammate mentions that the GitHub server they connected comes with ready-made requests, but he has no idea where to find them.

Those are MCP prompts. A Model Context Protocol (MCP) server can expose prompts, and Claude Code turns them into commands. To see them, he types `/` in Claude Code. The list shows every command available to him, including those from MCP servers, each written as `/servername:promptname (MCP)`.

He can also run one by typing the form `/mcp__servername__promptname`, such as `/mcp__github__list_prs`. One exception applies: prompts from a server named `anthropic-skills` aren't listed, because Claude Code reserves that name for skills synced from claude.ai.